An MCP (Model Context Protocol) tool can produce an image, and a later request to the Claude beta Messages API can send that image back from the earlier response. The image travels as a block with `type: "image"` whose `source` gives its media type and base64 data. To have the server transform the picture before the model sees it, the block can also set `transformations`. Such blocks, named `BetaMCPToolResultImageBlockParam`, sit alongside text blocks in the array form of an `mcp_tool_result` block's `content`, a field that alternatively accepts a single plain string.